**Q: I'm new to this. When the StockPilot agent works out a simple forecast on its own, does it have to write the averaging code each time?**

It doesn't need to. The `forecasting` skill in Anthropic's StockPilot workshop ships a script for the simple case, which the skill calls Path A: a rolling mean that the agent computes itself. The script takes a SKU and a horizon in days as its arguments:

```bash
python .claude/skills/forecasting/rolling_mean.py SKU-0057 14
```

According to the skill, running it costs one Bash call and about 200 tokens, with no subagent involved. The file is roughly 20 lines long, and the skill suggests reading it if you want to adapt it.